An observability lead keeps a hand-edited wiki table describing each place that Claude API traces are shipped to. The table drifts out of date, and he would prefer to fill it from live data.

The beta Claude API endpoint Retrieve a Telemetry Destination, `GET /v1/organizations/telemetry_destinations/{destination_id}`, returns a `BetaTelemetryDestination` object. That object describes an OpenTelemetry destination in four parts:

- the OTLP/HTTP endpoint that receives deliveries,
- the request headers sent with every delivery to it,
- what the exported spans contain,
- which workspaces it covers.

Those four parts can become his table's columns. In the example response, he finds `endpoint_url`, a `header_names` array of strings, a `traces` object with `content_mode`, and a `workspaces` object. For each `tdst_...` ID on his list, he makes one request and copies these values into a row.